A small internal viewer is planned at a cooking-class marketplace: staff should browse Claude conversation records and review files, and compare a file with its earlier versions. The developer asks which permissions the viewer's users need.

In an Enterprise Frontier Safeguards (EFS) customer-held S3 bucket, access comes from the users' own IAM policies:

- `s3:GetObject` under `transcripts/` and the review folders (`review-cases/`, `review-responses/`, `review-summaries/`, `review-notices/`).
- `s3:ListBucket`, limited to those folders by an `s3:prefix` condition.
- `kms:Decrypt` on the bucket's key.
- For earlier versions, `s3:GetObjectVersion` and `s3:ListBucketVersions`, with the same limits.

The folder limits matter because the same KMS key also encrypts the files of retained data. These users should therefore get no S3 grant on any other folder. The CloudFormation stack stays as deployed.